**Annotated listing: two Claude API clients for two environments (Anthropic Java SDK)**

A translation service runs on a build server and on developer laptops. Each place gets its own client.

```java
// Build server
AnthropicClient serverClient = AnthropicOkHttpClient.builder()
    .fromEnv()
    .responseValidation(true)
    .build();

// Laptop
AnthropicClient laptopClient = AnthropicOkHttpClient.builder()
    .fromEnv()
    .proxy(new Proxy(Proxy.Type.HTTP, new InetSocketAddress("proxy.example.com", 8080)))
    .build();
```

**`serverClient` mentions no proxy.** The build server starts Java with proxy flags such as `-Dhttps.proxyHost`, and the SDK's client honors JVM proxy settings by default.

**`laptopClient` sets its proxy in code.** The `proxy()` method takes a `java.net.Proxy`, and a `java.net.InetSocketAddress` supplies the host and port. HTTPS traffic also travels over `Proxy.Type.HTTP`. If this proxy required a password, the builder would need `proxyAuthenticator()` too.

**`responseValidation(true)` on `serverClient`** makes validation the default for all of its method calls. Validation means checking upfront that a response is completely well-typed. The client builder is the widest of three scopes.

`laptopClient` has no such setting, so a developer opts in through one of the narrower scopes:

```java
// One request
Message checkedRequest = laptopClient
    .messages()
    .create(params, RequestOptions.builder()
        .responseValidation(true)
        .build());

// One response object
Message checkedResponse = laptopClient.messages().create(params).validate();
```

In the first form, a `com.anthropic.core.RequestOptions` instance follows `params` (a `MessageCreateParams`) as the second argument of `create()`. In the second, `validate()` is appended to the call and the result goes straight into a `Message` variable.